More than $4 trillion in client capital is supported by one portfolio monitoring and analytics platform for institutional private equity investors, according to an Anthropic customer case study. The same account says that the platform serves a majority of the largest General Partners and Limited Partners globally. That company is Chronograph, a Claude Enterprise customer based in North America, classed as medium-sized in financial services, with a staff of 150+.